A data engineer runs Claude Code through Vertex and often steps away for twenty minutes while a pipeline job finishes. She wants cached prompt content to last longer across those pauses.

Claude Code 2.1.108 added an environment variable for this choice. Setting `ENABLE_PROMPT_CACHING_1H` opts into a 1-hour prompt cache TTL, where TTL (time to live) is how long a cache entry is kept. The variable works on API key access, Bedrock, Vertex and Foundry, so it covers her Vertex setup.

The same version added the opposite control: `FORCE_PROMPT_CACHING_5M` forces a 5-minute TTL.

Her colleague on Bedrock already has `ENABLE_PROMPT_CACHING_1H_BEDROCK` in his shell profile. Version 2.1.108 deprecated that Bedrock-specific name but still honors it, so his setting keeps working, and `ENABLE_PROMPT_CACHING_1H` is the name that also covers Bedrock.